**Briefing for a Team Lead: Questions About the Shortcut Plugin for Claude**

*What does the plugin do for a team?*

According to its Claude marketplace listing, the Shortcut plugin lets Claude search across a Shortcut workspace, follow progress toward objectives, plan iterations, write and edit docs, and create and update stories. The listing's stated aim is for planning and documentation to stay in step with what the team is shipping.

*Whose access does Claude use?*

It uses the access of the person making the request. The listing says that Claude operates through the user's own Shortcut account and permissions, which means that what Claude can see and what it can change are limited to what that user can see and change.

*Can Claude delete things in Shortcut?*

Three deletion tools appear in the listing. Two are named for planning objects, `delete_epic` and `delete_iteration`, and the third is `delete_workspace_token`. Because Claude changes only what the user can change, a deletion is subject to that user's Shortcut permissions like any other change.

*What do developers get in Claude Code?*

The listing describes a short sequence tied to coding work. A developer can bring up the story in progress, obtain the branch name suggested for it, and set the story to Done on shipping.